**Q: Do orders and shipping really need merging before they get folded in the single-agent-loop-kit support-desk example? It feels like an extra step.**

The as-tool plan in `anthropics/single-agent-loop-kit`, audited on 2026-10-09, called skipping the merge "a fair alternative". Its default first item was to merge `orders` and `shipping` into one subagent, which was then expected to be folded, meaning it stops being a separate agent. Both agents are thin, with 60 and 80 tokens of prompt and read-only tools, so folding the pair in one change is an option. The plan named the trade-off: doing so saves one eval run, and it gives up the safety of a step in which the main agent does not change.